A university lab's research coordinator, Ingrid, keeps a spreadsheet of graduate students with columns for name, thesis topic, start date, user ID and access level. She asks a colleague which columns a script needs in order to put each student into the lab's Workspace.

Only two of them end up in the request body. The Claude API's Create Workspace Member endpoint, a beta organization endpoint called with `POST /v1/organizations/workspaces/{workspace_id}/members`, takes the body parameters `user_id` and `workspace_role`. The first is a string holding the ID of the User being added. The second is the role that the new Workspace Member receives.

```json
{
  "user_id": "user_01WxYzAbCdEfGhJkMnPqRsTu",
  "workspace_role": "workspace_user"
}
```

The access-level column must be converted to an accepted role value, such as `"workspace_user"`; `workspace_billing` is not allowed. The Workspace's own ID travels in the URL path.